Credit memo preparation that took 40 hours fell to 2 minutes with Claude-built agents, a 1,200× speedup by the account on Anthropic's enterprise page. The financial services company behind the result is based in North America and uses Claude Platform. It described its decision-grade connected intelligence as key to unlocking AI for high-stakes credit and compliance decision-making. The company is Moody's.